**`block.toolset_name` as the first check in Python routing code**

`block.toolset_name` tells a Python application whether a `tool_use` block belongs to the Claude API's browser use tool (`browser_toolset_20260801`). It equals `"browser"` for the toolset's member tools, the individual operations such as `navigate`. Test it together with `block.name`, because a custom tool in the same request is allowed to reuse a member's name. Below, `handle_browser_action` stands for your own function that drives the browser.

```python
for block in response.content:
    if block.type == "tool_use" and block.toolset_name == "browser":
        content = handle_browser_action(block.name, block.input)
```